**I checked the Activity Feed an hour ago and saw no Anthropic access entries. Can I say nobody there viewed our data yesterday?**

Not yet. An `anthropic_access` event, the record Access Transparency creates when someone at Anthropic views your data, can land in the Compliance API Activity Feed as late as 2 business days after the access. A view from yesterday may still be on its way, so check again once that window has passed.

Even then, word the conclusion carefully. A feed without these events shows no access by Anthropic personnel to the data Access Transparency covers. It doesn't cover every piece of data in your organization, so the empty result doesn't extend beyond that scope.